Configuring a sandbox network allowlist with type hints became possible for Python developers in version 0.1.71 of the Claude Agent SDK for Python. That release matched the TypeScript schema by adding fields with camelCase names, specifically `allowedDomains` and `deniedDomains` along with `allowManagedDomainsOnly` and `allowMachLookup`. All four were placed on `SandboxNetworkConfig`.